**Protecting local data while updating Claude Desktop on Windows 10**

An uninstall or a reset can wipe out the data that Claude Desktop holds for its cloud provider setup, known as the Claude (third-party) data, before the move to Claude Enterprise has a chance to migrate it. The safe route to a newer release is an in-place update. This warning covers Windows versions older than Windows 11 (build 22000), such as Windows 10, where Claude was set up with the MSIX install.